Starting a fresh Claude Code session on a phone from a link means opening the new-session composer in the Claude mobile app (iOS or Android). The link may carry prompt text, a session mode, a GitHub repository and a branch, in the parameters `q`, `mode`, `repo` and `branch`, or it may carry none of them, since no parameter is mandatory. Values have to be URL-encoded, and the account needs access to Claude Code. The link that does this is `claude://code/new`.